**Q: I assumed an MCP process or extension proposal could get a decision any time, since it isn't a core protocol change. Am I wrong?**

Under SEP-3398, the Model Context Protocol release-cycle proposal accepted 2026-10-14, that assumption doesn't hold. Every type of SEP (MCP proposal) uses the same scheduled Core Maintainer review window. One shared window simplifies scheduling, and the proposal acknowledges the trade-off: a process or extension proposal that becomes ready outside the window can be delayed. The wait can still be used. Proposal development continues year-round, and continuous Working Group development and optional pre-review both help contributors prepare for the next window.